Hana maintains a dashboard that groups Claude for Government admin events by organization. After she swapped in a credential from her tenant administrator, some records arrived with no organization, and her grouping script stopped on them.

Those records are expected. A tenant-level key for the Claude for Government Compliance API, the read-only audit event feed, returns the events of every organization in the tenant together with tenant-level activity. That activity includes changes to single sign-on, to the list of tenant administrators and to tenant-wide settings. An event that belongs to no single organization has both organization fields set to `null`:

```json
{
  "organization_id": null,
  "organization_uuid": null
}
```

Hana updates her script to accept `null` in `organization_id` and `organization_uuid` and sends those events to a tenant-wide group on the dashboard.